`CLAUDE_CODE_DISABLE_NONESSENTIAL_TRAFFIC=1` turns off Claude Code's nonessential background traffic, such as version checks, telemetry, and release notes sent outside an organization's LLM gateway proxy. Set it alongside the gateway variables, in the same shell exports or settings-file `env` block:

```bash
export CLAUDE_CODE_DISABLE_NONESSENTIAL_TRAFFIC=1
```

It has two side effects. Auto-updates are disabled, so plan another update path such as your package manager or managed distribution. The fast mode availability check is suppressed, so on the Anthropic API `/fast` may report that fast mode is unavailable.